The reference custom tool loop for Claude Managed Agents in Python is started after the `user.message` has been sent. When it starts, it reads the session history and ends at once if the last turn there is over. The simple streaming loop uses the opposite order: it opens `client.beta.sessions.events.stream(session.id)` before the `user.message` is sent.